**Q: Do Helm and Docker Compose installs have different log criteria when verifying a Claude Enterprise MCP tunnel behind an HTTP forward proxy? We run one of each and want a single checklist.**

The log criteria are identical, so one checklist covers both. Pipe the tunnel client's log through this filter:

```bash
grep -E "relay authenticated|at capacity"
```

Then read the output for two things. First, the `relay authenticated` lines, which show that Anthropic accepted the connect token, have to list your route names. Second, there must be no `at capacity` line. The log passes only when both conditions hold.

What differs is how you fetch the log: `docker compose logs tunnel-client` on Compose, `kubectl logs` on Helm. Helm also adds a readiness check, where each pod shows `2/2` under `READY`.